**Restricting a Claude Desktop 3P user to one group's marketplaces**

To have a user receive the plugin marketplaces of a single group and nothing else, look at which of their permission policies ranks highest among those that define marketplaces. That policy controls whether lists from lower-ranked policies and from the organization are added. In the Enterprise Admin Console, clearing **Also include the organization’s marketplaces** under that policy's **Plugin marketplaces** shuts out both, leaving just its own list.